YAML frontmatter in a Claude skill, the fields between the --- delimiters in SKILL.md, accepts any standard YAML type: strings, numbers, booleans, lists and objects. Custom metadata fields are permitted too. Descriptions may be long, up to 1024 characters. Anthropic's Complete Guide to Building Skills for Claude lists these three allowances in its security notes. This tags field from the guide's example holds a list:

```yaml
tags: [project-management, automation]
```